**Sandboxed commands in Claude Code on my Ubuntu box die with `apply-seccomp: write /proc/self/setgroups`. What fixes that, and does the fix have a downside?**

Add an AppArmor profile for bubblewrap, one of the packages you install for Claude Code's Bash sandboxing on Linux. On Ubuntu, that profile is the remedy in two situations: when AppArmor stops bubblewrap, and when sandboxed commands fail with `apply-seccomp: write /proc/self/setgroups`, as yours do. The profile allows user namespaces for `/usr/bin/bwrap`. There is a security cost, because the permission isn't limited to Claude Code. For as long as the profile you add stays in place, programs other than Claude Code can also use bubblewrap to bypass Ubuntu's security restriction on user namespaces.